Four connect tokens are listed on the MCP tunnel that ties a catering company's menu and ordering servers to Claude Enterprise, and one of them was committed to a public repository. The Owner needs to kill that one without touching the other three.

On the tunnel's page (**Organization settings > Tunnels** in claude.ai), each token under **Setup tokens** or **Connect tokens** shows a partial **Token** value. The Owner matches that partial value against the leaked string, opens the three-dot menu for that token, and selects **Revoke**.

The revoke has a cost that the engineer should expect: every cluster or host that uses a revoked connect token disconnects and stays disconnected until it gets a new one. For each of them, the Owner later creates a token under **Connect tokens** and sends it through the secrets manager, and the engineer deploys it.